The healthy-loop signature is the `usage` pattern of a well-cached multi-turn loop on the Claude API. `cache_read_input_tokens` covers the whole prior prefix and grows turn over turn. `cache_creation_input_tokens` is roughly the previous assistant output plus the newly appended input, small relative to the conversation. `input_tokens` is just the tail after the last breakpoint, the position marked for caching by `cache_control`.